**Code review: is this session file listing missing anything?**

*TypeScript, Anthropic SDK, Claude Managed Agents. `session` is the session I created for this run of my agent.*

```typescript
client.beta.files.list({scope_id: session.id})
```

The filter is right, but a required header is missing. Setting `scope_id` to `session.id` limits the list to that session's files, and this filter requires the Managed Agents beta header `managed-agents-2026-04-01`. The SDK sets that header automatically on namespaces such as `client.beta.sessions`, but `client.beta.files` doesn't add it. Pass it through `betas`:

```typescript
client.beta.files.list({
  scope_id: session.id,
  betas: ["managed-agents-2026-04-01"],
})
```

The Files API itself is out of beta and otherwise needs no beta header, so this addition applies only to listings filtered by `scope_id`.